Whether an exchange belongs in the history is unknown until a Claude Messages API stream has finished, since the stop reason comes last. With the Anthropic Python SDK, capture the final message before leaving the `with` block, then decide:

```python
client = anthropic.Anthropic()
messages: list[anthropic.types.MessageParam] = [
    {"role": "user", "content": "Explain how stack canaries work."}
]

with client.messages.stream(
    model="claude-opus-5-6",
    max_tokens=1024,
    messages=messages,
) as stream:
    for text in stream.text_stream:
        print(text, end="", flush=True)
    response = stream.get_final_message()

if response.stop_reason == "refusal":
    messages.pop()
    print("\n[The reply was stopped. Please reword your question.]")
else:
    messages.append({"role": "assistant", "content": response.content})
```

The first branch removes the user turn and prints a notice. It handles a safety classifier stop, known as a streaming refusal.